**How do I set a custom server timeout on requests inside a Claude batch?**

You can't set one. The Messages API has a beta Server timeout parameter, `server_timeout_minutes`, but it is among the few parameters that Claude's Message Batches API doesn't support. A batched request that includes it returns a validation error, and batch requests use the default server timeout.

Most beta features do work in batches, so it's easy to assume this one carries over too. Drop `server_timeout_minutes` from the requests before submitting them as a Message Batch.